Asked by the CIO to audit "what AI our people actually have," a systems administrator named Luis lists the licenses and realizes the list says little. He needs a structure for the audit.

Claude Academy's tutorial "Building AI-fluent organizations" describes access as a compounding stack of four layers, each complementing the rest:

- **Models** come first: which ones people can reach, and how capable they are.
- **Harnesses** are the scaffolding around a model, such as agents and tool permissions.
- **Surfaces** are where AI shows up, from a chat window to the tools people already work in.
- **Features** are what's switched on, such as memory, projects or connections to the organization's data.

Luis can give the audit one part per layer, beginning with models, and record what staff have at each level.